**`fallbacks` plus `fallback_credit_token` in one request: allowed?**

*I want my manual retry to carry the credit token and also set `fallbacks`.*

The two conflict. A retry that carries `fallback_credit_token` can't set the `fallbacks` parameter, so leave it off that request. The token comes from a refusal's `stop_details` as part of fallback credit, a Claude Messages API beta (`fallback-credit-2026-07-01`) that lowers the price of retrying a refused request on another model.

Sending the token yourself is meant for retry code that you write, where you pick a permitted fallback model and send the same request to it. If you have no custom logic to run, use server-side fallback or client-side fallback, each of which applies the credit for you.